Wanting to cap open connections at ten thousand for a sports-scores agent, a developer types `10_000` for readability, and writes a bare `120` for a two-minute check interval.

Self-hosted Claude Managed Agents defines a format for each value type, and neither entry fits. An integer is plain digits, with no sign, leading zero, or underscore. A duration is a number with a unit, such as `30s`, `5m`, or `1h`. The corrected settings file reads:

```yaml
server:
  max_connections: 10000
health:
  check_interval: 2m
```

Lists are the third type to watch, because their form depends on where they are set. In the settings file, a list is a YAML list. In an environment variable, the same list is one comma-separated string.